**Cleaning up an inherited C# codebase. It goes through the beta client with an `output-128k-...` header just for long answers. Safe to remove?**

On Claude 4+ models, yes. Those models produce 128k output tokens natively, so neither an `output-128k-*` beta header nor the beta namespace is needed for it. In the Anthropic C# SDK, move the call to the non-beta `client.Messages`, use its streaming path, and set the limit:

```csharp
new MessageCreateParams {
    Model = "claude-opus-5-6",
    MaxTokens = 128000,
    Messages = [new UserMessageParam { Content = "Write the full migration guide." }],
}
```

Watch the `using` lines as you switch. Both the beta and non-beta namespaces define a `MessageCreateParams`, and `client.Messages` takes the one from `Anthropic.Models.Messages`.